**What can someone holding `ANTHROPIC_ENVIRONMENT_KEY` actually do in Claude Managed Agents?**

Two things. That variable holds the environment service key, which a self-hosted worker on the Claude API uses to poll its environment's work queue and to submit results back to sessions. Its scope is the work queue of one environment. Put every workload into a single environment and one key covers all of those sessions; spread workloads over several environments and each key covers only its own share. The key doesn't open memory stores, whose endpoints reject it. Workers that use Managed Agents through a cloud platform authenticate with that platform's credentials instead. Self-hosted sandboxes are a beta feature.